The Message Batches API is the Claude API's asynchronous way to run Messages API requests. Its endpoint is `POST /v1/messages/batches`. A developer submits a group of requests as one batch, the platform works through them in the background, and the results are collected later. Requests handled this way are billed at 50% of standard prices. Since the answers do not come back in the submitting call, the API fits jobs where nobody is waiting on an immediate reply.